**Q: I split my week between marketing assets and sales follow-ups. What do Adobe and HubSpot actually let me do inside Claude?**

Both were among the interactive connectors, which bring a tool's interface into Claude, that Anthropic described as available on November 10, 2026. With Adobe's, you can ask Claude to retouch, edit and add effects to photos. You can also ask it to highlight, edit and redact PDFs. HubSpot's covers the sales side: you can prioritize pipeline tasks and follow-ups, then act on them in Claude. Each one is connected from Claude's directory.